A developer can reject a pending tool call in a Claude Managed Agents session and explain the refusal to the agent, all from a terminal attached with the `ant` CLI's `ant beta:sessions connect`. Calls wait for a decision in two cases: `always_ask`, and `auto` when no determination was made. Besides plain **Yes** and **No**, the **Allow tool call?** prompt offers **No, and tell the agent why**. The explanation typed there becomes the `deny_message` of the event the CLI sends, `user.tool_confirmation`.